An analyst-turned-developer at a lending company needs her Claude agent to answer four kinds of questions: which cases resemble this one in meaning, which mention an exact merchant name, which score well on both, and which accounts are linked to this one. So far she has wired up only the first.

The Claude Cookbook's MongoDB Atlas recipe for Claude Managed Agents covers all four as patterns she can lift into her agent's custom tools:

- Vector search with `$vectorSearch`.
- Full-text search with `$search`.
- A hybrid of the two, fused with reciprocal rank fusion (RRF), using `$rankFusion`, which needs MongoDB 8.0 or later.
- Graph traversal with `$graphLookup`.

All four run over the same documents that the agent reads, writes and persists its decisions to, so she needs no separate search copy of her data. The notebook's pipeline builders are written inline for reading and reuse.